**I assume the segment skill in the Google Search Console – Automations.app plugin treats each country as a stand-in for a language, so traffic from France counts as French-language traffic. Correct?**

No, that is one of the two errors the skill is described as avoiding. The plugin's listing in the Claude marketplace says `gsc-device-country-segments` compares Search Console performance by device, country and locale "without misreading traffic-mix shifts or inferring language from country." So a searcher's country is not taken as evidence of their language. The other error concerns traffic-mix shifts, which are changes in the share of traffic that comes from each segment, such as each device type or country. The skill is one of the plugin's 12 read-only Search Console skills.